`name`, `model` and `tools` make up a minimal agent definition in Claude Managed Agents (beta `managed-agents-2026-04-01`). The `name` labels the agent, `model` holds an ID such as `claude-opus-5-6`, and the `tools` array contains the agent toolset entry, whose type is `agent_toolset_20260401`. This body is posted to `/v1/agents`:

```json
{
  "name": "Coding Assistant",
  "model": "claude-opus-5-6",
  "tools": [
    {
      "type": "agent_toolset_20260401",
      "default_config": { "permission_policy": { "type": "auto" } },
      "configs": [
        { "name": "web_fetch", "enabled": false },
        { "name": "web_search", "enabled": false }
      ]
    }
  ]
}
```